Picture a `dimensions` field meant to hold height and width that Claude structured outputs fill with `{}` every time. Declaring it as `dict` in the Python SDK, or as `z.record()` in the TypeScript SDK, causes this, because each SDK sends that field as an object whose `properties` is empty. Since the two keys are known ahead of time, the fix is to name them in a nested Pydantic model or, in TypeScript, a `z.object()`.